eve is a framework for building agents that Vercel was releasing at the time its Chief of Software, Andrew Qu, spoke with Anthropic. Qu said the framework is based on everything Vercel had learned from building agents internally and shipping those experiences itself. One of the core pieces of eve is skills, the format Anthropic published as an open spec and on which Qu had earlier built the skills.sh registry.